**Can the new root also sign certs for a couple of other internal services? And can I drop its cert next to the old one? Claude Enterprise MCP tunnel, we supply the server certificate.**

No on both counts. Dedicate the new certificate authority (CA) to the tunnel, so don't share it with those other services. For storage, make a new directory and save the CA's certificate there under the name `ca.crt`.

The old CA's certificate is also called `ca.crt`, and it's the file you fingerprint at the beginning of the replacement. The new `ca.crt` is the one you check renewed server certificates against. A separate directory keeps the two identically named files apart.